**Q: curl example for updating a Claude API org webhook, please?**

```bash
curl https://api.anthropic.com/v1/organizations/webhooks/$WEBHOOK_ENDPOINT_ID \
    -H 'Content-Type: application/json' \
    -H 'anthropic-version: 2026-10-21' \
    -H 'anthropic-beta: webhooks-2026-10-07' \
    -H "Authorization: Bearer $ANTHROPIC_API_KEY" \
    -d '{}'
```

Set `WEBHOOK_ENDPOINT_ID` to the organization webhook endpoint's ID and `ANTHROPIC_API_KEY` to your key. Then replace `{}` with the fields to change, chosen from `description`, `enabled_events`, `name`, `state` and `url`. For example, `-d '{"name": "ops-alerts"}'` changes the label and nothing else.

Keep the `anthropic-beta` line, because the request returns `404` without it. A `404` also comes back until Anthropic turns organization webhook endpoints on for your organization. The feature is in beta and isn't available to organizations with HIPAA readiness enabled.